**A restart in the middle of a booking**

A developer's agent for a dog grooming salon runs on `claude-sonnet-5-6` through the Claude API. It checks the calendar with one tool and books a slot with another. The server sometimes restarts between those calls, so the developer is choosing what to write to disk, and the reasoning that comes with each response looks safe to skip.

That reasoning arrives in thinking blocks, the parts of a response that summarize the work Claude did before answering. While a tool loop is running, meaning Claude is calling tools and receiving results, storing those blocks and sending them back is required. The checkpoint must include them.

After the booking is done and the customer is only chatting, the rule softens to a recommendation. Returning the blocks is still worthwhile, because the models that keep earlier blocks use that reasoning.